**Q: Someone at bolt.new went on record saying Claude Opus 4.6 reasons more deeply than earlier models, didn't they?**

Yes, that was Garrett Serviss, VP of Marketing at bolt.new. Anthropic's February 9, 2026 article on customers' early testing of Claude Opus 4.6 quotes him: "Opus 4.6 diagnosed bugs on the first try that we'd failed to fix across five-plus attempts with previous models. The jump in reasoning depth is real." The assessment is Serviss's own, and bolt.new was one of four customers the article followed through early access, the days before public launch in which selected companies test a pre-production model against real workloads.